**One retry routine for rate limits and overloads, or two?** *My job queue calls Claude Managed Agents all night, and it currently sleeps a fixed interval after either error. Fine?*

Handle them separately, since the Managed Agents (beta) guidance differs for each:

- **429 `rate_limit_error`** means you sent too many requests. Read the rate limit headers on the response and take the retry timing from them.
- **529 `overloaded_error`** means the service is temporarily overloaded. Retry with backoff, spacing the attempts further apart.

A fixed sleep ignores both pieces of advice: it discards the timing that a 429 response supplies, and it is not backoff. You can tell the two apart by HTTP status or by the `type` inside the body's `error` object.